CMEK (customer-managed encryption keys) applies to data at rest on Claude Platform. Two kinds of data fall outside it and are encrypted with Anthropic's key: data that isn't at rest, and data with a TTL (time to live) shorter than 24 hours. Cache is an example. The features that hold this data remain available to an organization that uses CMEK.